**How to write, test and ship Canopy's infrastructure**

These steps follow the build plan for Canopy, the project management app specified in `prompts/canopy/BUILD_PLAN.md` in Anthropic's `riv2025-long-horizon-coding-agent-demo` repository. The repository is archived, and its README advises treating the code as a starting point and not as a production-ready template.

**1. Write the stack.** The plan says the agent must write an AWS CDK TypeScript stack as part of the generated code. It requires six kinds of resource: a single-table DynamoDB table with global secondary indexes (GSIs), a Node.js 20 Lambda function bundled with esbuild, an API Gateway HTTP API with CORS configured for the frontend origin, an S3 bucket for static assets, a CloudFront distribution with SPA routing, and least-privilege IAM roles.

**2. Export the outputs.** Four `CfnOutput` values are listed: `ApiUrl`, `FrontendBucketName`, `DistributionId` and `DistributionDomain`.

**3. Add the required tests.** They go in `infrastructure/test/`. A snapshot test compares `cdk synth` output with a known-good template. Assertion tests check the DynamoDB key schema and GSIs, the Lambda runtime, memory and timeout settings, the API Gateway CORS configuration, and least privilege in the IAM roles.

**4. Run the tests and validate synthesis.**

```bash
cd infrastructure && npm test
cd infrastructure && npx cdk synth
```

Synthesis produces the CloudFormation template. CDK handles the esbuild bundling of the Lambda handlers.

**5. Build the frontend.** Running `npm run build` in `frontend/` produces the `dist/` folder.

**6. Leave deployment to CI/CD.** Under the plan, GitHub Actions runs `cdk deploy` and an S3 sync.